**Q: High school ELA. What student evidence should the `k12-lesson-differentiation` skill ask me for, and will it change much?**

For grades 6–12, the English language arts (ELA) reference of Anthropic's `k12-lesson-differentiation` skill tells Claude to ask, after generating the tiered plan, for exit ticket results or writing samples that show where inference or argument structure breaks down. As for how much it changes, the reference says that formative data at these grades usually confirms the default assumption rather than inverting it. That default assumption is that below-level students have gaps in vocabulary and background knowledge. The word is "usually," so your evidence can still point elsewhere.